`chat_channel:write` is the Zoom classic OAuth scope described as "View and manage current user's team chat channels". Per the Zoom plugin's reference in Anthropic's knowledge-work-plugins repository, it covers creating, updating, deleting, batch deleting, joining and leaving channels. Membership APIs under it invite and remove members (including batch removal), promote members to administrators and batch demote administrators. It also covers creating, updating and deleting channel mention groups, and adding or removing their members.